# The structure of `SDKUsageReport` in the TypeScript Agent SDK

When a Claude Code session driven by the TypeScript Agent SDK (`@anthropic-ai/claude-agent-sdk`) delivers a `/usage` result, the `SDKAssistantMessage` that delivers it carries the report as data in a field named `usage_report`. The type of that field is `SDKUsageReport`. Agent SDK v0.3.273 and later export it, and it is experimental, so its shape may change.

The report has two top-level fields, `session` and `rate_limits`.

**`session`** holds Claude Code's running cost and usage totals: `total_cost_usd`, `total_api_duration_ms`, `total_duration_ms`, `total_lines_added`, `total_lines_removed` and `model_usage`, which maps each model name to a `ModelUsage` entry. These totals are read from the same ledger that supplies `total_cost_usd` and `modelUsage` on `SDKResultMessage`. Claude Code works out `session.total_cost_usd` locally from token counts, which makes it an estimate and not the amount the plan bills. The usage-credits spend that the server reports sits separately in `extra_usage`.

**`rate_limits`** describes the plan. It contains the plan's usage rows in `limits` and the usage-credits spend in `extra_usage`. The whole field is `null` when Claude Code couldn't get the plan's usage, for example when the session's OAuth token lacks the `user:profile` scope.

Inside `rate_limits`, each entry of `limits` describes one usage meter, passed along as the server sent it. The server decides which meters apply, along with their scope, labels, severity and order, so an application renders the rows verbatim. Two states without rows mean different things:

- An empty array means that the server reported no meters.
- `null` means that Claude Code has no rows to report.